**The unified tool registry in an MCP application**

A unified tool registry is the combined list of tools that an AI application builds when it uses the Model Context Protocol (MCP). The application fetches the available tools from every MCP server it is connected to and merges them into this one registry, which the language model (LLM) can access. From it, the LLM understands which actions it can perform, and the appropriate tool calls are generated during conversations. In protocol version 2026-07-28, each server's tools are obtained with a `tools/list` request.